**My Rust tool needs a "be brief" instruction, adaptive thinking and high effort. Can one call carry all of that, or do I pick?**

One request holds all three. In the Anthropic Rust SDK (beta), each setting is a method on the request builder, added before `.build()`:

```rust
let question = MessageParam::user("Why does ice float?");
let params = MessageCreateParams::builder()
    .model(Model::ClaudeOpus5_6)
    .max_tokens(1024)
    .messages([question])
    .system("Be brief.")
    .thinking(ThinkingConfigAdaptive::new())
    .output_config(OutputConfig::new().effort(EffortLevel::High))
    .build();
let message = client.messages().create(params).await?;
```

`.system(...)` sets the system prompt. `.thinking(...)` receives `ThinkingConfigAdaptive::new()` for adaptive thinking. Effort is the one that nests: you create an `OutputConfig`, call `.effort(EffortLevel::High)` on it, and hand that to `.output_config(...)`.